The `resources` array accepts three kinds of item when a Claude Managed Agents session is created: files, GitHub repositories and memory stores. Each one is attached at startup to the session's container, the isolated compute instance where the agent's tools execute. The array is optional. Memory stores carry a restriction: they are accepted only at session creation, and `resources.add()` cannot attach one later.